Before each run, a veterinary clinic's scheduling agent spends its first turns trying to fetch the clinic's source code with shell commands, and the developer wants the code already sitting there when work starts. In Claude Managed Agents, a `github_repository` session resource does this. The repository is cloned into the session container during initialization, before the agent begins execution, so the first turn can go straight to the task.

Once mounted, the agent can read files, edit them, commit and push, all by running `git` through the `bash` tool. In the TypeScript SDK:

```ts
const session = await client.beta.sessions.create({
  agent: agent.id,
  environment_id: envId,
  resources: [
    {
      type: 'github_repository',
      url: 'https://github.com/owner/repo',
      authorization_token: process.env.GITHUB_TOKEN,
    },
  ],
});
```

The resource covers filesystem and git access only. Opening pull requests additionally needs GitHub MCP server access.